Which value identifies a workspace inside the AWS KMS key policy for a key you supply to Anthropic? Check its form. If it begins with `wrkspc_`, you have the workspace ID, and that is not the value the policy uses. Policies for customer-managed encryption keys (CMEK) name a workspace by the UUID Anthropic gave it for encryption, which is called its compartment ID.